Windows-style paths are an anti-pattern in Agent Skills on Claude Platform. File paths in a Skill should always use forward slashes, even on Windows. Unix-style paths work across all platforms, whereas paths written with backslashes cause errors on Unix systems.

```text
Good:   scripts/helper.py    reference/guide.md
Avoid:  scripts\helper.py    reference\guide.md
```